# Design Note: What a Generated inputSchema Leaves Unsaid

The MCP Python SDK generates the tool definition that Claude reads from a tool's Python function. The `name` field comes from the function's name, `description` comes from the docstring, and `inputSchema` comes from the inputs and their type hints. This note concerns the last of these.

Take a room-search tool, `find_available_rooms`, with three inputs:

| Python input | Entry in `inputSchema` |
|---|---|
| `day: date` | `{"format": "date", "type": "string"}` |
| `hour: int` | `{"type": "integer"}` |
| `people: int = 1` | `{"default": 1, "type": "integer"}` |

Each entry records the kind of value that the input takes. It does not tell Claude how to pick the value. The entry for `hour` is the clearest case: an integer could belong to a range of 1 to 12 or a range of 0 to 23, so 2 p.m. could be sent as either 2 or 14.

The remedy is an input description, and its wording matters. "The hour." merely restates the input's name, so the ambiguity survives. "Start hour on a 24-hour clock (2 p.m. is 14)." identifies the range, since a 24-hour clock runs from 0 to 23, and its example fixes the value for 2 p.m. Claude is left with a single choice.

The same gap opens for any input that has a unit or a format, so those inputs call for particular care when a tool is designed:

- For a duration, say whether it is measured in minutes or hours.
- For a price, say whether it is in dollars or cents.
- For a country, say whether the tool expects a name like Germany or a code like DE.